Some Zoom integrations need to stay on a chosen person's camera rather than follow whoever is the active speaker, for example to run per-user vision processing or to show a feed that a moderator selected. March 2026 brought Zoom RTMS a way to do this. The limit is one: RTMS currently delivers only a single individual participant video stream at a time, so several participants cannot be subscribed this way. The Zoom plugin's media-types reference calls the pattern single individual participant video.